**Where the company login addresses are configured**

Leila is a product manager for an AI workspace app sold to businesses. An early build asks every employee to paste their company's login URLs into a personal settings page, and a customer's IT administrator is tired of emailing those URLs to new hires.

The app is a Model Context Protocol (MCP) client, and it supports the Enterprise-Managed Authorization extension, which lets an organization control MCP server access through its identity provider (IdP). One requirement for such a client is support for organization configuration: it must allow administrators to configure the enterprise IdP's endpoints. This is typically done through organization-level settings rather than per-user settings.

Leila therefore moves the IdP endpoint fields out of the personal settings page and into organization-level settings that the administrator manages. Employees then authenticate with their existing corporate credentials.